**Time travel, booleans and NULLs in aggregations**

Because most BigQuery functions ignore NULLs in aggregations, `IFNULL()` or `COALESCE()` is the advised tool there. Time travel in Databricks is written with `VERSION AS OF`, a Delta feature listed next to `DESCRIBE HISTORY`. True/false values in PostgreSQL and Redshift have a native BOOLEAN type, used with `TRUE`/`FALSE`. Each of these three notes sits in its own dialect's block of `references/sql-dialects.md`, the file that the data-context-extractor skill keeps in the data plugin of Anthropic's knowledge-work-plugins repository.